A recruiter, Adaeze, added a connector and a plugin for her chats while using her company's Claude setup. She switches to her claude.ai login on the same laptop, finds neither one, and files a help-desk ticket.

Nothing is broken. She added them in Claude Desktop on third-party (3P), the mode that runs on the company's inference provider. On a device without the migration to Claude Enterprise turned on, standard Claude Desktop (the claude.ai mode) doesn't load the connectors, plugins, or extensions that users added outside **Code** in 3P mode.

The servers that her administrator lists in the `managedMcpServers` configuration key mostly don't appear either. From those entries, standard Claude Desktop loads only a built-in Microsoft 365 connector that is set in the device's managed profile. The help desk can tell Adaeze to use her additions from 3P mode.